**Q: Where do I import `Request` from for Claude Message Batches in Python, and what goes inside it?**

In the Anthropic Python SDK, `Request` comes from `anthropic.types.messages.batch_create_params`. Its companion type, `MessageCreateParamsNonStreaming`, sits in a different module, `anthropic.types.message_create_params`.

```python
from anthropic.types.message_create_params import MessageCreateParamsNonStreaming
from anthropic.types.messages.batch_create_params import Request

request = Request(
    custom_id="request-1",
    params=MessageCreateParamsNonStreaming(
        model="claude-opus-5-6",
        max_tokens=16000,
        messages=[{"role": "user", "content": "Summarize climate change impacts"}]
    )
)
```

Each `Request` represents one entry in the batch and has two parts. The `custom_id` is your own label, which comes back with the result. The `params` value wraps the Messages API arguments, such as `model`, `max_tokens` and `messages`. Collect these objects in a list and submit it with `client.messages.batches.create(requests=requests)`.